3D CAD Converter is a plugin listed in the Claude marketplace. Its listing describes it as a way for an AI agent to use 3D CAD Converter on a Windows PC. The work it handles is converting 3D and CAD (computer-aided design) files, and the listing names STEP, IGES, STL, OBJ, FBX, glTF and 3MF, along with other 3D/CAD formats. According to the listing, it runs locally on the user's files.